Step 4 of Anthropic's single-agent-loop-kit skill, which turns a subagent into a tool, has the main agent check the subagent's conclusion against data it can read cheaply before repeating that conclusion to the user. A main agent with no data tools has only the evidence inside the returned result to go on. The step says to leave it that way, because giving it a data tool would be a second change, and to list the gap under what was skipped.